The `user_profile_id` argument of `client.messages.create` in the Python SDK attributes a Claude API request to an end customer. It takes the ID of a user profile, the customer's record, which is created first. Each customer is registered once, and the ID is stored because creation isn't idempotent.

```python
profile = client.user_profiles.create(
    name="Example Corp",
    access_type="passthrough",
    external_user_details={"reference_id": "cust-123"},
)
message = client.messages.create(
    model="claude-opus-5-6",
    max_tokens=16000,
    messages=[{"role": "user", "content": "Hello"}],
    user_profile_id=profile.id,
)
```